**Reading, changing or removing one memory store in the Claude API beta**

Working on a single memory store in the Claude API beta means putting its `memory_store_id` at the end of the path and choosing the method for the job. Changes go through POST, reads through GET, and removal through DELETE.

```
POST /anthropic/v1/memory_stores/{memory_store_id}
GET /anthropic/v1/memory_stores/{memory_store_id}
DELETE /anthropic/v1/memory_stores/{memory_store_id}
```

These are listed in the beta reference as Update a Memory Store, Retrieve a Memory Store and Delete a Memory Store.